A `compaction` block with `content` set to `null` means that threshold compaction (beta, `compact_20260112` edit) reached its token trigger on a Claude API message thread but produced no summary. The API still stops at that point. `stop_reason` is `"compaction"`, or `"refusal"` when safeguards blocked the summary. Since the stop reason can take either value, code should search the response for the block itself instead of testing `stop_reason` alone. Nothing from the request that hit the trigger is stored by the API.